Support staff at a furniture-assembly help service want a debug screen that labels each Claude API response property as "has a value", "sent as null" or "not sent". The Go developer's first version merges the last two.

The Anthropic Go SDK keeps a `respjson.Field` of metadata per property under the response's `JSON` field. Its `.Valid()` method returns false for a missing property, a `null` one and one that failed to unmarshal, so it cannot separate them. The raw text from `.Raw()` can: `respjson.Null` equals `"null"` and `respjson.Omitted` equals `""`. Here `res` is an illustrative response struct with a `Name` field:

```go
switch {
case res.JSON.Name.Valid():
	fmt.Println("has a value")
case res.JSON.Name.Raw() == respjson.Null:
	fmt.Println("sent as null")
case res.JSON.Name.Raw() == respjson.Omitted:
	fmt.Println("not sent")
default:
	fmt.Println("could not be unmarshaled")
}
```